**Matcher values in the enterprise-devops hooks file: which ones appear?**

Three patterns appear in the `hooks/hooks.json` of `enterprise-devops`, the advanced Claude Code plugin example in the plugin-structure skill of Anthropic's plugin-dev plugin. The `matcher` is the field on each hook entry that says what the entry applies to.

```json
"matcher": "Write|Edit"
"matcher": "Bash"
"matcher": ".*"
```

`"Write|Edit"` matches either of two tools, Write or Edit, and is used under `PreToolUse` for secret scanning. `"Bash"` matches a single tool and shows up under both `PreToolUse` and `PostToolUse`. The third, `".*"`, is a catch-all, and the example uses it for the entries under the `Stop` and `SessionStart` events.